**My perfectly formatted `allowed_domains` entry still gets rejected. Why?** No scheme, no wildcard, plain ASCII, and the Claude API refuses it anyway.

Check your organization's settings in the Claude Console. Domain restrictions configured there apply together with the ones you send on a web search or web fetch tool, and two conflicts cause errors.

First, if the organization has an allowed list, your request's `allowed_domains` has to be a subset of it. Any entry outside that list triggers a validation error. Second, if your request's allowed list contains a domain the organization blocks, the API responds with a `400` error naming the entries in conflict.

A request can narrow the organization's allowed list but cannot add to it, so remove the offending entries from the request or have the Console settings changed.